**I heard JAKALA roughly doubled its team productivity with Claude. Is that right?**

No, the reported gain is smaller than that. JAKALA, the data and AI company based in Milan, put the rise in overall team productivity at about 30 percent. The number appears in Anthropic's customer case study among the results of JAKALA's hybrid agent model, a setup that pairs Claude-based agents with human teams who review, approve and carry out the agents' proposals. The case study adds that senior strategists at JAKALA now spend the majority of their time on strategic and advisory work.